A colorist at a film post-production house made a plugin for herself in Claude and handed it to the editors. The studio's tools developer sketches two features: a panel showing who received it, and a button that passes it to the sound team too.

Only the panel can be built on the Plugins API, which is limited to Claude Enterprise organizations. These handoffs are called shares. They exist only on member-owned plugins, and the API treats them as read-only, so it has no call to add, change or remove one. The panel reads them with `GET /v1/organizations/plugins/{plugin_id}/shares`, using an Enterprise Admin API key with `read:plugins`.

The panel's wording needs care as well. A listed share gives access only while that kind of sharing is turned on for the organization in claude.ai. If group sharing is off, the editors' entry in the list does not mean the editors can use the plugin.